People, companies, wallets and transactions can all be screened for fraud risk and for anti-money laundering (AML) risk through a plugin offered in the Claude marketplace, by that plugin's own description. The screening is requested in natural language and runs through a Model Context Protocol (MCP) server. The listing that makes this claim is the one for the Didit MCP server.